**Q: Once a customer links their Claude organization to my app, does every request for them hit their bill? I'd like to cover some calls myself.**

Linking doesn't fix the payer. In Claude Platform's Linked billing beta, you decide request by request. To charge the customer, set `billing_policy` to `{"type": "billing_policy", "bill_to": "user_profile"}`. To pay yourself, omit `billing_policy` or set `bill_to` to `"self"`. Any request that sends `billing_policy` needs the `user-profiles-billing-2026-10-01` beta header, and you name the customer's user profile in both cases.

One exception applies. An organization that Anthropic has limited to billing customers has to bill the customer, and the Claude API refuses its self-paid requests with `linked_billing_required`.